**One credential helper configuration for Windows, macOS and Linux**

A single configuration for a third-party (3P) Claude Desktop deployment can cover a mixed fleet of Windows machines and macOS or Linux machines. That became possible on 2026-09-17 with v2.2553.0, which let Windows devices take their credential helper from a separate key in place of `inferenceCredentialHelper`. The value must be the executable's absolute path, and the key is named `inferenceCredentialHelperWindows`.